A localization agency has an agent polish translated product manuals until they satisfy a style rubric. Project managers sometimes cancel a job early, and the agency's dashboard needs to label those jobs differently from graded ones.

In Claude Managed Agents, that rubric-graded iterate loop is called an outcome and is started with a `user.define_outcome` event. If an outcome is active when the client sends `user.interrupt`, the agent halts and the interrupt also marks `span.outcome_evaluation_end.result: "interrupted"`. The dashboard can read the `result` field of the `span.outcome_evaluation_end` event and show "cancelled" when it holds that value.

The label won't appear if the session is paused at its budget (`stop_reason: budget_reached`). At that pause, an interrupt is accepted and ignored, so the outcome is not marked `"interrupted"`.